**What JSON do I send in the body to block a connector?**

*I'd love a curl example for Set Connector Request Block. I can't work out the payload.*

There is no payload. The call is a POST with an empty body, and the connector is identified in the URL by its connector directory ID (prefixed `mcpd_`):

```bash
curl https://api.anthropic.com/v1/organizations/connector_request_blocks/$DIRECTORY_CONNECTOR_ID \
    -X POST \
    -H 'Content-Length: 0' \
    -H 'anthropic-version: 2026-10-21' \
    -H 'anthropic-beta: ce-connectors-2026-09-16' \
    -H "Authorization: Bearer $ANTHROPIC_API_KEY"
```

Set `$ANTHROPIC_API_KEY` to an Admin API key with the `write:connector_requests` scope. Leaving out the `anthropic-beta` header produces a `404`. This Claude API endpoint is part of the beta Connectors API, available to Claude Enterprise organizations only, and the call denies every member waiting on the connector.